Mateo runs a two-person agency and juggles client sites with a pile of terminal tabs and calendar reminders for weekly chores. He finds code changes hard to judge as scrolling text, and he would rather not work inside an IDE at all.

The Claude desktop app is built for this. It is a standalone app that includes Claude Code and runs it outside an IDE or terminal. In it, Mateo can review diffs visually, keep multiple sessions running side by side for different clients, schedule recurring tasks in place of his reminders, and start cloud sessions. Getting going takes three steps after installation: open Claude, sign in, and click the **Code** tab to start coding. The desktop app works with a Claude subscription.